**Q: Zoom Video SDK on Windows. None of my callbacks fire. Why?**

Check first whether your application runs a Windows message loop. The `video-sdk/windows` skill in the partner-built Zoom plugin for Claude describes that loop as mandatory for the Zoom Video SDK for Windows. The SDK uses the Windows message pump for its callbacks, and without the pump the callbacks are queued but never fire. The skill attributes 99% of "callbacks not firing" issues to a missing message loop and calls it the most common issue. Its fix is documented in `troubleshooting/windows-message-loop.md`.